**Q: I pay for Claude Pro through my iPhone's App Store and want to switch to a Team plan. Can I upgrade directly from what I have?**

No. A Claude Pro, Max, or Ultra subscription purchased through the Apple App Store can't be upgraded to Team in place. The order matters: first cancel the iOS subscription in your Apple ID settings, and then begin the Team upgrade. Any refund for the App Store subscription has to be requested from Apple directly, at reportaproblem.apple.com, using the Apple Account that made the purchase. Apple grants these refunds at its discretion, and the Claude Support team can't access or refund App Store charges.